`anthropic-version` and `anthropic-workspace-id` are the two headers listed for the Get a Model endpoint (`GET /v1/models/{model_id}`) of the Claude Models API. Each takes a string value, and each is marked optional. An example Claude API request sends only the first of them, alongside its authorization header:

```bash
curl https://api.anthropic.com/v1/models/$MODEL_ID \
    -H 'anthropic-version: 2026-10-21' \
    -H "Authorization: Bearer $ANTHROPIC_API_KEY"
```